**Q: Beginner question. When my own machine runs an agent's tool calls for Claude Managed Agents, which piece decides the folder they work in?**

That job belongs to `AgentToolContext`, the execution context for tool calls in a self-hosted worker. It does three things. It sets the working directory, it sets the path policy that the file tools (`read`, `write`, `edit`, `glob`, `grep`) follow, and it can download the session's skills, which go to `<workdir>/skills/<name>/`.

With `EnvironmentWorker`, the helper in the Python, TypeScript and Go SDKs that handles polling, setup and tool runs, the context is managed for you. With the lower-level session tool runner, you create it yourself. Its path policy doesn't constrain `bash`. Managed Agents is a beta feature (`managed-agents-2026-04-01`).